Era Context, a Claude marketplace plugin for personal finance, lists eight tools whose names start with the knowledge prefix, more than in any other of its groups:

```
knowledge__confirm_or_reject_inference
knowledge__defer_question
knowledge__forget
knowledge__get_financial_context_and_overview
knowledge__get_pending_questions
knowledge__recall_history
knowledge__remember
knowledge__show_question_ui
```

The names refer to remembering, forgetting, recalling history, getting a financial overview, confirming or rejecting an inference, and handling questions.